**My `budget_tokens` line vanished in the migration diff**

*I'd set a token budget for thinking. After running the Claude Code migration, the field is gone. Bug?*

That edit is intended. One of the breaking parameter changes handled by `/claude-api migrate`, part of the `claude-api` skill, is the conversion of budget-based thinking to adaptive thinking. Your code had this shape, with a number in place of `N`:

```text
thinking: {type: "enabled", budget_tokens: N}
```

The migration turns it into:

```text
thinking: {type: "adaptive"}
```

So `type` changes from `"enabled"` to `"adaptive"`, and the `budget_tokens` field is dropped along the way. The skill explains what it changes and why as it edits, so its output should include the reasoning for this line.